To find retailers whose products suit a particular interior style at several price points, a user planning a renovation can have Claude search the web, though this step is optional. The part that cannot be skipped is showing the style. Pinterest boards, interior design screenshots or photos of individual elements have to be uploaded, because these inspiration images are the required context for Claude's renovation plan.